If incidents routinely go 40 minutes before someone declares them, that delay counts as the week's process finding, on the reasoning that an unmeasured intake path cannot be fixed. Measuring it takes two timestamps: symptom onset from the alert/thread timeline and the declaration from the incident record. The median and worst gap between them for the week is what Claude is told to report in the weekly handoff under the `handoff` skill of Anthropic's On-Call Kit (anthropics/oncall-kit), where the item is headed "Intake health".